The right table exists and is well annotated, but the agent at an insurance marketplace keeps missing it among an enormous number of fields. The platform engineer needs a way to shrink the search.

Anthropic's data team calls this retrieval failure. In "How Anthropic enables self-service data analytics with Claude" (June 3, 2026), it recommends pairwise skills, meaning a knowledge skill and a runbook skill; in Claude Code, skills are markdown folders read on demand. The knowledge skill is a thin top-level router. It tells the agent to try the semantic layer of defined metrics first and, without coverage there, points to ~30 reference files for the domain describing tables, columns, joins and gotchas, loaded on demand. This narrows a million-field warehouse to a few dozen curated files before a query is ever written.